Claude Opus 5.6 costs $4 input / $20 output per million tokens, and Claude Sonnet 5.6 costs $2 / $10. Both have an October 2026 knowledge cutoff and always-on adaptive thinking, in which the model decides how much to think. Claude Haiku 5.5 starts from $0.10 / $0.50, has adaptive thinking, and has a June 2026 cutoff. All three match Claude Mythos 5 on 1M context and 128K max output, but their effort parameter defaults to `medium` on the Claude API, while Claude Mythos 5 defaults to `high`.